To have the Claude API cache the last cacheable block of a request with the least setup, add a single field at the top level of the `client.messages.create` call in the TypeScript SDK:

```typescript
cache_control: { type: "ephemeral" },
```

The field sits at the same level as `model`, `max_tokens`, `system` and `messages`. This approach is called automatic caching, and it is the easiest way to use prompt caching, the feature that lowers the price of context repeated across requests.